**How an app answers a tool permission request (TypeScript Agent SDK)**

When a tool call from Claude needs a permission decision, an application built on `@anthropic-ai/claude-agent-sdk` can give one of two answers: let the call proceed or refuse it. The `canUseTool` callback normally expresses that choice by resolving to an object whose `behavior` is either `"allow"` or `"deny"`. No third `behavior` value exists. In the TypeScript Agent SDK, the union of these two shapes is named `PermissionResult`.

```typescript
// the two possible shapes, in minimal form
const approved = { behavior: "allow" };
const refused = { behavior: "deny", message: "Not approved." };
```